Most cost-cutting techniques were turned down when Anthropic's cookbook worked through an example Claude API workload, and even the nearest contenders on cost lost a correct answer apiece. The cause was a mismatch with the workload's shape. Nothing numeric needed computing, which ruled out code execution. The loops ended too soon for context editing or compaction to help. The tool schemas were too small to justify tool search. Profiling a workload first shows which levers it can use.